When a developer needs a single version of a skill from the Claude API, and not a listing of versions, the request has to name both the skill and the version. The first goes in the `skill_id` path parameter and the second in the `version` path parameter at the end of the path.

```
GET /v1/skills/{skill_id}/versions/{version}
```

Sent with GET, this request reaches the endpoint named Get Skill Version.